When a shift supervisor at a furniture factory clicks "Plan tomorrow's cuts," the C# app behind the button has to put an agent to work. The agent and its cloud environment were both created weeks ago; the missing piece is the call that begins an actual run.

A run in Claude Managed Agents (beta) is a session, which pairs an existing agent with an existing environment by their IDs. With the Anthropic C# SDK:

```csharp
using Anthropic.Models.Beta.Sessions;

var session = await client.Beta.Sessions.Create(new()
{
    Agent = agent.ID,
    EnvironmentID = environment.ID,
    AsyncTools = new BetaManagedAgentsSessionAsyncToolsEnabledParams(),
});
```

The two property names differ in form: the agent's ID goes in `Agent`, the environment's in `EnvironmentID`. Nothing about the agent is redefined here, since agents persist and are referenced by ID. If the run needs a spending budget, it goes into this same call, because one can't be added after the session is created.